**Keys of the typed `agent` hash in Ruby: `type`, `id`, `version`**

The typed hash form of `agent` is one of the values that `client.beta.sessions.create` accepts in the Anthropic Ruby SDK when it starts a Claude Managed Agents session. It has three keys. `type` is the string `"agent"`, `id` comes from `agent.id`, and `version` comes from `agent.version`, where `agent` is the object returned by `client.beta.agents.create`.

```ruby
session = client.beta.sessions.create(
  agent: {type: "agent", id: agent.id, version: agent.version},
  environment_id: environment.id,
  title: "Quickstart session"
)
```

Here `environment` is an environment created earlier with `client.beta.environments.create`.